`TodoWrite` is the Claude Code tool that manages the session task checklist. It is disabled by default, with `TaskCreate`, `TaskGet`, `TaskList`, and `TaskUpdate` taking its place. In sessions that have those task-tracking tools, you can turn `TodoWrite` back on by setting `CLAUDE_CODE_ENABLE_TASKS` to `0`:

```
CLAUDE_CODE_ENABLE_TASKS=0
```